# Template: a design brief that Claude Sonnet 5 can follow precisely

Vague direction such as "make it clean and minimal" tends to push Claude Sonnet 5 from one fixed palette to another. The reliable alternatives are a concrete specification or a round of proposed options before building. This template serves the first, and each slot is filled from a desktop landing-page brief for a supplement brand.

| Slot | Example entry |
|---|---|
| Atmosphere | Cold and monochrome, without bright accent colors |
| Layout | Clear horizontal sections in a centered max-width container, generous margins |
| Typography | A square, angular sans-serif with wider letter spacing |
| Buttons | Flat, with subtle hover changes |
| Palette | Only #E9ECEC, #C9D2D4, #8C9A9E, #44545B and #11171B |

Every entry names something the model can build, which is why a filled template replaces the default style instead of nudging it.

The brief covers one page. A standing directive against the generic look that users call "AI slop" goes in the system prompt, and it works well next to either approach:

```text
<frontend_aesthetics>
NEVER use generic AI-generated aesthetics like overused font families (Inter, Roboto, Arial, system fonts), cliched color schemes (particularly purple gradients on white or dark backgrounds), predictable layouts and component patterns, and cookie-cutter design that lacks context-specific character. Use unique fonts, cohesive colors and themes, and animations for effects and micro-interactions.
</frontend_aesthetics>
```

Teams that want more depth than this short block can turn to the frontend-design skill in the anthropics/claude-code GitHub repository, at the path `plugins/frontend-design/skills/frontend-design/SKILL.md`.